# Worked example: counting a conversation after a tool call

An application has asked `claude-opus-5-5` for the level of the S&P 500 through the Claude API, offering it a client tool, which is a function the application runs itself. Suppose the reply held a `tool_use` block: its `name` selected `get_stock_price`, its `input` was `{"ticker": "^GSPC"}`, and its `id` labelled the call. The application ran the function and got `259.75 USD`.

That value goes back in a following `user` message as a `tool_result` block, whose `tool_use_id` repeats the `id` of the call. Before sending the turn, the application measures it with the beta `POST /v1/messages/count_tokens` endpoint, which counts without creating a Message:

```bash
curl https://api.anthropic.com/v1/messages/count_tokens \
    -H 'Content-Type: application/json' \
    -H 'anthropic-version: 2026-10-21' \
    -H "Authorization: Bearer $ANTHROPIC_API_KEY" \
    -d '{
      "model": "claude-opus-5-5",
      "thinking": {"type": "adaptive"},
      "tools": [{
        "name": "get_stock_price",
        "description": "Get the current stock price for a given ticker symbol.",
        "input_schema": {
          "type": "object",
          "properties": {"ticker": {"type": "string"}},
          "required": ["ticker"]
        }
      }],
      "messages": [
        {"role": "user", "content": "What'\''s the S&P 500 at today?"},
        {"role": "assistant", "content": [{
          "type": "tool_use",
          "id": "toolu_01D7FLrfh4GYq7yT1ULFeyMV",
          "name": "get_stock_price",
          "input": {"ticker": "^GSPC"}
        }]},
        {"role": "user", "content": [{
          "type": "tool_result",
          "tool_use_id": "toolu_01D7FLrfh4GYq7yT1ULFeyMV",
          "content": "259.75 USD"
        }]}
      ]
    }'
```

The body needs `messages` and `model`, while `thinking` and `tools` are optional additions, as `system` would be. What comes back is a `BetaMessageTokensCount` object. Its `input_tokens` figure totals the supplied messages, system prompt and tools, which in this request means the three messages and the one tool definition.